Reading a saved Claude API request and resending it intact are separate jobs in the Anthropic Go SDK. So that code can look at the fields, call `UnmarshalJSON`. So that nothing is lost on the way out, call `param.SetJSON`, available from v1.20.0; a `MessageNewParams` then goes out with the raw JSON as its body, and later edits to body fields are not sent. The first call is left out for a lone union value, because the SDK sends a filled variant rather than the raw JSON:

```go
var tool anthropic.ToolUnionParam // same for a single MessageParam
param.SetJSON(b, &tool)           // b holds the raw JSON; no UnmarshalJSON
```